How a user authenticated during a successful SSO (single sign-on) sign-in is reported by the Claude Compliance API as either "sso" or "unspecified". The value lives in `auth_method` on the `sso_login_succeeded` activity returned by `GET /v1/compliance/activities`. Code that reads it should also handle null and a missing field, since entries recorded before the field's introduction may not contain it.